"Do I forward this URL to the brewery?" asks an account coordinator at a beverage-label copywriting platform. She has just flagged the brewery's profile as eligible in the Claude Console, and a link to `https://portal.anthropic.com` appeared on screen. A developer was about to automate emailing it.

No email is needed. That link leads to the Verification Portal, and the Claude Console might display it when a user profile is added or marked. The platform doesn't need it for a customer it marked.

The reason is how marking works for Enterprise Frontier Safeguards (EFS): Anthropic accepts the platform's mark in place of its own verification. On Claude Platform, the platform neither creates nor sends an EFS verification link for a customer it marked as eligible. The developer can drop the automation, and the coordinator can leave the link alone.